Turning a numeric participant ID into a readable name takes two calls in the Zoom Windows Meeting SDK, according to the raw video capture guide in the Zoom plugin for Claude. The name arrives as a wide string, a `const wchar_t*`, and the guide's example writes it out through `std::wcout`. It comes from `GetUserName()` on an `IUserInfo*`, the object that the participants controller (`participantsCtrl`) returns from `GetUserByUserID(userId)`.

```cpp
IUserInfo* userInfo = participantsCtrl->GetUserByUserID(userId);
if (userInfo) {
    const wchar_t* userName = userInfo->GetUserName();
}
```